Compare the first and the last request in Anthropic's Python example of a cached Claude Message Batch, and three settings match: the model, the token limit and the system blocks that hold the cached document. Their values are `claude-opus-5-6`, `max_tokens=16000` and `shared_system`, a list whose document block has `"cache_control": {"type": "ephemeral"}`. The two requests part ways only in the user question inside `messages` and in their `custom_id`.

```python
requests = [
    Request(
        custom_id=f"analysis-{i}",  # varies
        params=MessageCreateParamsNonStreaming(
            model="claude-opus-5-6",  # fixed
            max_tokens=16000,  # fixed
            system=shared_system,  # fixed
            messages=[{"role": "user", "content": question}]  # varies
        )
    )
    for i, question in enumerate(questions)
]
```